A handler that searches an error string for a familiar OpenAI phrase becomes unreliable once the OpenAI SDK is pointed at the Claude API. The structure of the error still matches what the OpenAI API uses, but the detailed wording does not. Printing the text while debugging or saving it to a log is fine; any other dependence on it is not. Anthropic calls this property of its OpenAI SDK compatibility layer error message compatibility: consistent format, non-equivalent messages.